A team that reaches Claude through Microsoft's cloud authenticates with that platform's credentials, under the offering named Claude in Microsoft Foundry. The rule is the same on the other clouds. Code uses the hosting platform's own credentials for Claude Models on Google Cloud, for Claude Platform on AWS, and for Claude on Amazon Bedrock, whichever of its two paths (`bedrock-mantle` or `bedrock-runtime`) the code takes.